**Context rules for Claude's thinking**

The context rules for Claude's thinking answer two questions about a Claude API conversation. One is how thinking counts against the context window, which follows documented rules. The other is which earlier thinking blocks, meaning blocks of thinking produced previously in the conversation, are kept. That second answer depends on the model, since each model has its own behavior. Claude Platform documents these rules together with what invalidates the prompt cache.